`data_residency` is the block on a workspace, managed through the Admin API, that holds the workspace's residency policy. It contains two fields relevant to Claude Managed Agents (beta). `allowed_inference_geos` is either a list of geos or the literal `"unrestricted"`, and it bounds what an agent's `inference_geo` pin can point at. `default_inference_geo` is the geography that serves model requests from agents that have no pin.